# How to keep working on a Claude doc or sheet you were invited to

Email invitations (beta) let someone give you access to a specific Claude artifact. These steps apply after you accept an invitation, particularly when the artifact is a doc made with Claude Docs or a sheet made with Claude Sheets.

**1. Keep a route back.** There are two ways to return to the artifact later: open the link in the invitation email again, or bookmark the artifact while it is open.

**2. Pick a suitable device.** If you were invited to a sheet and want Claude's help, open the sheet in a browser. Claude Mobile doesn't have the chat button for sheets.

**3. Bring Claude in.** Click "Start chat" at the top of the doc or sheet, and ask Claude to work on it with you. After you have started a chat, the same button reads "Chat," so look for the shorter label on later visits.

**4. Expect limits tied to your access.** The person who invited you chose an access level, such as Viewer, Commenter, or Editor. Claude can do some of what that access allows, which is not necessarily everything that you could do yourself.

**5. Know where the content goes.** Whatever Claude reads from the doc or sheet becomes part of a chat in your own Claude account. If you ask it to summarize a planning doc that a friend invited you to, the material it reads for that summary joins your chat.